**Turning off thinking is HIPAA eligible on the Claude Messages API, so I figure the thinking titles beta is too. Correct?**

No, the two have different statuses. Turning off thinking (Claude's reasoning before an answer) on `/v1/messages` is HIPAA eligible, but thinking titles are not. The beta header involved is `thinking-display-titles-2026-12-01`.

The API enforces this. When a request comes from a HIPAA-enabled organization and carries that header, it returns a 400 error. Such an organization needs to leave `thinking-display-titles-2026-12-01` out of its requests, so check for the header in any code that you copy or reuse from another project.